# Questions and answers: when a QuickBooks response covers something other than what was asked

These answers draw on the QuickBooks report traps file in Anthropic's Small Business plugin.

**Why limit an aging call at all?**
The file says QuickBooks aging reports overflow the output limit unless they are constrained, for example with `top_n`.

**Does the summary of a limited call still describe the whole ledger?**
No. Its `summary` block reflects only the rows returned. It is not marked as partial, and nothing in the response mentions truncation.

**What may a skill say when it has only that limited call?**
It must not quote `summary.totalReceivables` or `summary.totalPayables` from a constrained call. When no other call is available, the skill marks the figure "top N only" in the output and states the limit out loud.

**Can dates narrow the sales-by-product report?**
They cannot. `qbo_accounting_get_sales_by_product_summary` takes `startDate` and `endDate` and throws them away, always returning year-to-date. The file shows a request for the quarter 2026-04-01 → 2026-06-30 and one for the month 2026-01-01 → 2026-01-31 returning results identical to the cent: USD 36,587.65 and 22 units.

**Does that response admit what it did?**
It does so quietly. Even when a quarter was requested, the payload carries:

```
"period": "This Year"
```

**Is this a case against QuickBooks, and do other accounting connectors behave the same way?**
The file describes itself as a gotcha list for one connector and not a preference for or against QuickBooks. It expects that the discipline of reading the rows almost certainly applies to MYOB, NetSuite and Xero too, but says none of its content has been verified against those three.